**Q: Does the Claude Code VS Code extension pick up my `NODE_EXTRA_CA_CERTS` file, or is that just for the command line?**

The extension's own requests trust it as of Claude Code 2.1.307 (October 21, 2026). That release changed those requests to trust the certificate file that `NODE_EXTRA_CA_CERTS` names, whether the variable is set in the environment or in user settings. The same release brought certificate filtering in line with the command-line interface (CLI): both the extension's own requests and its voice dictation were changed to filter their trusted certificates as the CLI does. Mind the difference in scope. The filtering change covered requests and dictation alike, while the `NODE_EXTRA_CA_CERTS` change was announced for the extension's own requests.